**Collection paths in the Claude Skills API**

`/v1/skills` and `/v1/skills/{skill_id}/versions` are the two collection paths of the Claude Skills API, meaning paths that address a set of items instead of one item. They share a convention: `POST` creates and `GET` lists.

```
POST /v1/skills                        CreateSkill
GET  /v1/skills                        ListSkills
POST /v1/skills/{skill_id}/versions    CreateVersion
GET  /v1/skills/{skill_id}/versions    ListVersions
```

The first path deals in skills, while the second deals in the versions of the skill named by `skill_id`. No beta header is required, since the Skills API is out of beta.